Generic answers from an AI often come from missing background about the work at hand, according to a Claude Academy course for life scientists. The remedy it teaches is to supply your research, your methods and your goals in a way that carries over from one session to the next. These lessons appear under the title "Give AI the context and goals it needs" in AI Fluency for Scientists, which is in beta.